**Keeping eval rounds comparable**

Comparing an early round with a later one only works if both executed the same way. A mid-loop shift in how the harness or serving platform reuses environments, batches work or sets defaults breaks that comparison for a Claude-powered app under hill-climbing. Check the artifacts that runs leave behind to confirm behavior you rely on, such as each case getting its own environment. The preventive measure, applied from first round to last, is pinning the runner and its dependencies.